Having finished his C# chatbot, Yusuf wants to try it against three tool programs his classmates wrote, one each in .NET, Python and Node. He is unsure how to tell it which one to use.

His chatbot is the C# Model Context Protocol (MCP) client from the tutorial (.NET 10.0 or higher), and the three programs are MCP servers. The client takes the server's path as a command-line argument, placed after `--`:

```bash
dotnet run -- path/to/server.csproj # dotnet server
dotnet run -- path/to/server.py # python server
dotnet run -- path/to/server.js # node server
```

Each run takes one path and connects to that server. If Yusuf also built the weather server from the MCP server quickstart, his command looks something like this:

```bash
dotnet run -- path/to/QuickstartWeatherServer
```

That form works because the client treats an existing directory as a .NET server project.